**On-call question: edited history or damaged signature?**

*An alert shows a Claude Opus 5.6 400 starting ``Invalid `signature` in `thinking` block``. A colleague says that always means we edited the conversation. True?*

No, read the rest of the message. The Claude API uses that opening clause for two separate problems.

If "The block is bound to a different conversation" comes next, the history-editing check failed: the system prompt, the tool list or an earlier message changed since the thinking block was produced.

If that sentence is absent, the signature itself was tampered with. That case is a 400 whatever value `thinking.block_binding.prefix_mismatch_behavior` holds, so the beta `"drop_block"` setting that gets past a history mismatch won't rescue it.